A Claude Enterprise rollout is organized around five decisions, each covering its own area. Structure & Identity deals with organizations and groups. Access settles surfaces and connectors. Governance is about customization. Spend covers caps and escalation, and Visibility covers measurement and retention. Claude Academy's course on deploying Claude Enterprise uses these five names throughout and asks administrators to assign an owner to each one.